**Q: I run Claude Code against another vendor's model with a small context window. Long sessions suddenly fail on every turn. What happened?**

Claude Code 2.1.323 (November 12, 2026) changed the context window it assumes for a model ID it doesn't recognize, from 200K to 1M. The release warned that a session on another vendor's model with a smaller window can, once full, fail every turn until you run `/clear`.

To keep the 200K assumption, set this environment variable before the session fills:

```bash
export CLAUDE_CODE_DISABLE_1M_CONTEXT=1
```

If you only want compaction to happen earlier, use `/autocompact`. For a session that is already full and failing, `/clear` is the way out.